An administrator who wants to add a group to a Claude Enterprise tenant programmatically sends an HTTP POST request to the Claude API path `/v1/organizations/rbac_groups`. This operation is named Create RBAC Group and belongs to the beta organization part of the API. It works only when the organization is a Claude Enterprise organization, and the group it produces lives in that Enterprise tenant.